**Questions and answers on compaction in Claude Code 2.1.311 and 2.1.312**

Compaction is the step in which Claude Code replaces a conversation with a summary written by the model. Versions 2.1.311 and 2.1.312 changed how it is controlled and how its effects are reported.

*What happens if the model's compaction reply contains no summary?*
Since 2.1.311, Claude Code usually asks for the summary one more time before it replaces the conversation.

*Can a settings file switch compaction back on?*
It can't do so through `DISABLE_COMPACT`. Version 2.1.311 made that variable one-directional in settings files and in a mod's `$.env.set`: from those places it can only turn compaction off, not back on.

*Does a subagent's own window setting matter when `CLAUDE_CODE_AUTO_COMPACT_WINDOW` is set?*
It does from 2.1.312 onward. A subagent's `autoCompactWindow` used to have no effect on the window set by that variable. It now lowers the window, and it still never raises it.

*Does a compacted cloud session arrive complete when it is teleported?*
Not always. Version 2.1.311 improved `/teleport` and `claude --teleport` to warn when a compacted cloud session loads from its last compaction. In that case the messages it summarized aren't in the local copy.

*How far does `claude purge` reach?*
The same release changed the command to say that it deletes data only on this computer, not anything stored by Anthropic.